`id`, `type`, `version`, `created_at`, `updated_at` and `archived_at` are the fields that Claude Managed Agents (beta) adds when it responds to agent creation. The rest of the response echoes your configuration and supplies defaults for omitted `model` fields. This excerpt is from an example agent created with `model="claude-opus-5-6"`:

```json
{
  "id": "agent_01HqR2k7vXbZ9mNpL3wYcT8f",
  "type": "agent",
  "model": {
    "id": "claude-opus-5-6",
    "effort": { "type": "medium" },
    "speed": "standard"
  },
  "version": 1,
  "archived_at": null
}
```